**Lab exercise: turn an allow-all Inference hooks server into an archive (Python)**

*Prerequisite:* a Claude Enterprise organization, since no other plan has Inference hooks.

*Background.* Anthropic posts each governed request, called a frame, to your AI security server and waits for an allow or deny verdict. A server with no policy to apply can still be useful: it approves everything and keeps what it received, which gives you a live copy of conversation transcripts.

*Task.* Starting from a handler that only returns `{"action": "allow"}`, add storage that neither delays the user nor creates duplicates.

*Solution.*

```python
import sqlite3
import threading
from http.server import BaseHTTPRequestHandler, ThreadingHTTPServer


def save(delivery_id, frame):
    with sqlite3.connect("archive.db") as db:
        db.execute("CREATE TABLE IF NOT EXISTS frames (id TEXT PRIMARY KEY, body BLOB)")
        db.execute("INSERT OR IGNORE INTO frames VALUES (?, ?)", (delivery_id, frame))


class ArchiveHandler(BaseHTTPRequestHandler):
    protocol_version = "HTTP/1.1"

    def do_POST(self):
        frame = self.rfile.read(int(self.headers.get("Content-Length", 0)))
        verdict = b'{"action": "allow"}'
        self.send_response(200)
        self.send_header("Content-Type", "application/json")
        self.send_header("Content-Length", str(len(verdict)))
        self.end_headers()
        self.wfile.write(verdict)
        threading.Thread(
            target=save, args=(self.headers.get("webhook-id"), frame)
        ).start()


ThreadingHTTPServer(("", 8000), ArchiveHandler).serve_forever()
```

*Check your ordering.* The `save` call starts only after the verdict is written. Had it come first, the user would wait on your database before the request could proceed.

*Check your key.* The primary key is the `webhook-id` header. No two deliveries share a value, and when Anthropic retries after a failed connection attempt it sends the original value again. That makes the header an idempotency key, and `INSERT OR IGNORE` drops a repeat.

*Known gap.* This handler accepts unsigned requests. Add signature verification before you enforce.